Passing an optional argument by its position is not the way to set it in the Anthropic PHP SDK for the Claude API. Whenever a parameter comes with a default value, the caller has to write the parameter's name in front of the new value. Configuring a client shows the pattern twice, once for `requestOptions` and once for `maxRetries`:

```php
use Anthropic\RequestOptions;

$client = new Client(requestOptions: RequestOptions::with(maxRetries: 0));
```

This `name: value` syntax is the PHP feature called named parameters.